**Ran /code-review in Claude Code and nothing came back right away. Broken? Also, is it free to run on every change?**

A delay is normal. `/code-review`, the command that reviews your change in a clean context without your session's history, runs in the background. It takes anywhere from seconds to a few minutes, and the findings arrive in your conversation once it finishes.

It isn't free of usage. A review counts against your usage like any other task, so save it for changes that deserve a second look. A simple one-line edit often needs only a glance at the diff, while a large, sensitive or destructive change is a good reason to run the review.